**Which Zoom scope for pulling webhook logs on my own marketplace app?**

Among Zoom's classic OAuth scopes, `marketplace_app:read` fits that job. The Zoom plugin for Claude, in the anthropics/knowledge-work-plugins repository, lists it with the description "View your marketplace app information" and five associated APIs:

- Get information about an app
- Get a user's app requests
- Validate an app manifest
- Export an app manifest from an existing app
- Get webhook logs

The webhook logs you want are the last item. The same scope also lets you look up an app's information and a user's app requests, and it covers two manifest operations, validating a manifest and exporting one from an existing app.